# Worked example: AppArmor blocks Claude Code's sandbox on an Ubuntu laptop

Priya turns on Bash sandboxing, the Claude Code feature that limits where Claude's shell commands can write and which hosts they can reach. She sees `Ubuntu's AppArmor restriction on user namespaces stops bubblewrap here`.

**Step 1: packages.** On Linux and WSL2, `bubblewrap` and `socat` should be installed before any other startup or mid-session fix. Priya confirms that she has both.

**Step 2: confirm the restriction.** She runs `sysctl kernel.apparmor_restrict_unprivileged_userns`, which returns `1`, so the restriction is on. With it on, bubblewrap can also print `setting up uid map: Permission denied` or `loopback: Failed RTM_NEWADDR: Operation not permitted`. Her `sandbox.failIfUnavailable` setting is off, so Claude's shell commands run unsandboxed while bubblewrap is stopped.

**Step 3: add a profile.** She would skip this step if her managed settings set `sandbox.bwrapPath` to a path other than `/usr/bin/bwrap`. They don't, and her machine has no `/etc/apparmor.d/bwrap-userns-restrict` profile to disable, so she runs:

```bash
sudo tee /etc/apparmor.d/bwrap > /dev/null <<'EOF'
abi <abi/4.0>,
include <tunables/global>

profile bwrap /usr/bin/bwrap flags=(unconfined) {
  userns,
  include if exists <local/bwrap>
}
EOF
sudo systemctl reload apparmor
```

Then she restarts Claude Code. Until she removes this profile, programs other than Claude Code can also use bubblewrap to bypass Ubuntu's user namespace restriction.

**Step 4: only if bubblewrap is still stopped.** The fallback is this command, followed by another restart of Claude Code:

```bash
sudo sysctl -w kernel.apparmor_restrict_unprivileged_userns=0
```

It disables the restriction for every program until the computer restarts.